`isalpha()` at identifier start is an example row for C-family sources in the Claude Code Migration Kit's RULEBOOK.md template. It advises deciding the identifier-start and continuation character sets explicitly and never reaching for the target language's "is alphabetic" helper unchecked. The stated reason is that target helpers disagree with C's `isalpha()` on underscore and on locale. As evidence, the row cites the kit's Run 2, where `_` accepted at identifier start gave error offsets that were off by one byte.